Fast iteration on an analysis is the reason that loaded models, dataframes and variables are held in memory from start to finish in Anthropic's scientific workbench. That workbench, Claude Science, also takes on environment setup and upkeep for each analysis. When a job has to be run, it authors the batch script, submits it and manages it, either locally on the user's machine or remotely on a compute cluster.